Confidence is what the number measures when Claude grades user content in Anthropic's Python risk-scoring example: how sure it is that a message warrants moderation given the application's unsafe categories. High risk is 3, medium risk 2, low risk 1 and no risk 0. A written reason is requested for levels above 0 only. This is the response format in the `assess_risk_level` prompt, where `"risk_level"` holds the grade:

```
{
  "risk_level": <Numerical field denoting the risk level>,
  "categories": [Comma-separated list of violated categories],
  "explanation": <Optional. Only include if risk level is greater than 0>
}
```